A research librarian ran her citation-cleanup skill through many test runs and got back a tidy set of averages. The overall numbers look fine, yet she suspects that one test behaves strangely and that the averages are hiding it.

When the skill-creator plugin's analyzer agent is given benchmark results, its role is to review all of the run results and write freeform notes that help the user understand skill performance. The emphasis is on patterns that would not be visible from aggregate metrics alone.

The analyzer's sample notes show the kind of finding it looks for, such as "All 3 without-skill runs for eval 1 produced empty output" or "Eval 3 shows high variance (50% ± 40%) - run 2 had an unusual failure that may be flaky". Without-skill runs belong to the `without_skill` configuration, the one tested alongside `with_skill`.